Passing validation once does not exempt a Claude Managed Agents scheduled deployment for good. If the deployment lets its agent continue during tool calls and you later swap in a different agent, the API tests model support again, just as it did when the option was first switched on. Those two moments, enabling `async_tools` and changing the agent while it is enabled, are when the async tools model check runs.